# Before and after: what `set-attributes` does to a key you reuse for Claude CMEK

A key that is already in Azure Key Vault can serve as a customer-managed encryption key (CMEK) for Claude Platform or Claude Enterprise, provided it is a supported type: 256-bit AES (`oct-HSM`), or RSA (`RSA-HSM` or `RSA`) of 3072 bits or larger. One command, run in the Azure CLI or Cloud Shell, takes the place of creating a key.

Suppose the current version of the key carries two tags, `team=search` and `stage=draft`, and you run this:

```bash
az keyvault key set-attributes \
  --vault-name <your-vault-name> \
  --name <your-key-name> \
  --ops wrapKey unwrapKey \
  --tags anthropic-org-<ORGANIZATION_UUID>=true team=search
```

`<ORGANIZATION_UUID>` is your Anthropic organization ID in lowercase.

| Property | Before | After |
| --- | --- | --- |
| Permitted operations | Whatever the key allowed | `wrapKey` and `unwrapKey` only |
| Organization tag | Absent | `anthropic-org-<ORGANIZATION_UUID>=true` |
| `team=search` | Present | Kept, because it was listed |
| `stage=draft` | Present | Gone, because it wasn't listed |

The last two rows follow from how `--tags` works: it replaces the current version's tags instead of adding to them. Every tag worth keeping has to be repeated as `name=value` next to the organization tag.

The organization tag is the reason for running the command, since Claude's verification fails on a key without it. When you add the key in either product, the dialog box shows the **Organization tag** to look for, so compare the two before clicking **Add**.

Access is the one thing this command leaves unchanged. You still have to create Anthropic's service principal and assign it a role on the key.